**Triggering a backend action from a component over WebSocket**

For an interactive component in the email agent demo (anthropics/claude-agent-sdk-demos) to run an action on the server, the client sends a WebSocket message with three values: the component instance, the action and the parameters. These go in `instanceId` and `actionId`, both strings, and `params`, typed `Record<string, any>`. A message running an action with the ID `update_my_state` could look like this:

```typescript
{
  type: 'component_action',
  instanceId: 'comp_1',
  actionId: 'update_my_state',
  params: { name: 'New item' }
}
```

The message type for this purpose is `component_action`.